**An issuer address that serves only as a string**

Must Anthropic be able to connect to your issuer's URL? In two of the three key modes of Claude Platform's Workload Identity Federation, no. There the registered `issuer_url` is just matched against the token's `iss` claim. One such mode downloads the signing keys straight from a public URL you name, useful when OIDC discovery is absent or internal: `{ "type": "explicit_url", "url": "https://..." }`. The other takes keys supplied in the issuer configuration and is called `inline`.